**Q: Used scheme colors in pptxgenjs, got Office's default palette instead of mine. Fix?**

pptxgenjs cannot write theme colors, so scheme colors resolve to Office's stock palette until a second step runs. The pptx skill in Anthropic's anthropics/skills repository supplies that step as `applyTheme`, from `scripts/apply_theme.js`. Call it after the file is written:

```js
await pres.writeFile({ fileName: "deck.pptx" })
await applyTheme("deck.pptx", THEME)
```

Here `THEME` is the object holding the deck's name, fonts and hex colors. If a scheme color sits in an option that accepts only hex, such as `shadow.color` or `valGridLine.color`, `applyTheme` throws and changes nothing. Fix what the error names and rebuild the deck.